**Console settings that run commands without asking the developer**

When a developer reaches Claude Code 2.1.336 or later, commands that an admin previously saved in the Enterprise Admin Console can begin running on that developer's computer, and Claude Code shows no request for permission beforehand. An admin should therefore look in two places: the JSON on the console's **Claude Code** page, and the JSON in every group's policy. The settings to look for are `hooks` and `statusLine`, which are the only ones in that JSON able to run a command.